To build enthusiasm for AI that Anthropic says top-down mandates can never produce, a company can have teams compete at solving real business problems with AI. People learn organically in that setting, according to Anthropic. The format is the hackathon, which Anthropic's Enterprise AI Transformation Guide presents as experiential learning that organizations should not overlook while scaling beyond pilots.